**Q: We want our tech lead to be able to close findings in Claude Approvals by resolving threads. How do we add her, and what about a thread that's already resolved?**

Edit the `findings` key in your Claude Approvals policy file to add or change the list, and merge that change. Claude Approvals is the GitHub check that reports who still has to approve a pull request.

Wait five minutes after the merge. Then, if the review thread is still marked resolved, reopen it and have someone on the `findings` list, such as your tech lead, resolve it. Should the **Claude Approvals** check still not pass after that, push a fix.